Run with `--comprehensive`, the `update` skill in Anthropic's productivity plugin (anthropics/knowledge-work-plugins) flags missed todos. Claude compares the user's activity against `TASKS.md`, the plugin's task list, and surfaces action items that aren't tracked. The skill's examples include a chat message saying "I'll send the updated mockups by Friday", an email saying "I'll review the API spec this week", and a recurring meeting whose project has no active tasks. The user picks which items to add.